# How to move an adaptive thinking workload to Azure-hosted Microsoft Foundry

Follow these steps when an app that calls Claude's Messages API on Microsoft Foundry (hosted on Anthropic) switches to Microsoft Foundry (hosted on Azure). They concern adaptive thinking, the mode where Claude works out on each request whether reasoning is needed and how much.

1. **See whether your model makes the move.** The Azure host covers fewer models. Adaptive thinking on any Claude Fable or Claude Mythos model, on Claude Opus 5.6, 4.7, or 4.6, or on Claude Sonnet 4.6 is listed for the Anthropic host alone.

2. **Pick a replacement if it doesn't.** The Azure-hosted choices are three Opus models (Claude Opus 5.5, Claude Opus 5, Claude Opus 4.8), three Sonnet models (Claude Sonnet 5.6, Claude Sonnet 5.5, Claude Sonnet 5), and Claude Haiku 5.5, seven in total.

3. **Set the thinking value.** Adaptive thinking takes no `budget_tokens`:

   ```json
   {"thinking": {"type": "adaptive"}}
   ```

4. **Revisit how you keep thinking short.** If the replacement is Claude Sonnet 5.5 or Claude Haiku 5.5, don't count on prompt wording to reduce thinking, because it doesn't do so reliably. Use a lower effort level, effort being the calibrated control for thinking depth. Claude Fable 5.2 has the same limitation, though it isn't among the Azure-hosted models.

5. **Record the feature's data-handling status accurately.** For `/v1/messages`, adaptive thinking is eligible for HIPAA readiness. On that same endpoint it is eligible for zero data retention (ZDR), except that Covered Models are subject to restrictions.

6. **Measure before you ship.** Send the same requests before and after the switch, then compare how often Claude thinks, output tokens, latency, and answer quality.